A network engineer has routed Claude Code sessions on his company's self-hosted runners through a proxy that checks requests and adds credentials. He assumes that the proxy now stands in front of everything a session can touch, so he leaves the runners' outbound network rules as they were.

The self-hosted Agent Proxy, in public beta, leaves two paths open. It doesn't prevent a session from reaching the Anthropic API directly wherever the session's egress rule allows that. It also doesn't prevent a session from reading the secret that its runner starts with.

The egress rule decides what a session can reach from its runner, so he should limit that rule to the proxy. He should also plan on the basis that sessions can read the runner's starting secret, because the proxy doesn't hide it.